**Finding out which RBAC Groups exist in a Claude Enterprise tenant**

To see programmatically which RBAC (role-based access control) Groups a Claude Enterprise tenant contains, send a `GET` request to `/v1/organizations/rbac_groups` on the Claude API. That operation is named List RBAC Groups. One condition decides whether it can be used at all: only Claude Enterprise organizations have access to the RBAC Groups API, so an organization that is not on Claude Enterprise cannot use this call.

```
GET https://api.anthropic.com/v1/organizations/rbac_groups
```